A developer's project-scaffolding agent froze overnight. Claude had requested an installer, the installer stopped to ask a yes-or-no question, and nothing ran afterward. No error appeared anywhere.

The cause lies in how a persistent session for Claude's bash tool (`bash_20250124`) detects the end of output. The application keeps one bash process alive and runs every command Claude requests inside it. A pipe to a live process never reports end-of-file, so the session prints a sentinel, a unique marker line, after each command and reads until that line appears. A command that never completes, such as one waiting for input, never reaches the sentinel. The read waits forever and the session is blocked.

Give every command a deadline. Once it passes, stop the shell and everything the command started, then restart the session. The bash tool's session can't run interactive commands at all, including `vim`, `less` and password prompts.